**One channel that replies, filters senders and relays approvals**

A developer who wants a single Claude Code channel to answer messages, reject unknown senders and forward permission prompts can start from one assembled example. A channel is an MCP server that delivers external events to a session. The reply tool, the sender check and permission relay all live together in the final version of `webhook.ts`, written in TypeScript. Anyone jumping straight to that version must first do the project setup and add the `.mcp.json` entry from the basic webhook receiver example. The feature is a research preview that Team and Enterprise organizations have to turn on explicitly.